**Knowing when a Managed Agents session has finished its reply**

After sending a message to a Claude Managed Agents session, code needs to wait before reading the answer. A polling loop handles this: fetch the event list repeatedly, stop on the idle signal, and give up at a deadline. The 1-second interval and 60-second limit below match the April 7, 2026 Claude Cookbook tutorial on prompt versioning. The signal to look for is a final event of type `session.status_idle`.

```python
def wait_for_idle(session_id):
    deadline = time.time() + 60
    while time.time() < deadline:
        events = client.beta.sessions.events.list(session_id).data
        if events and events[-1].type == "session.status_idle":
            return events
        time.sleep(1)
    raise TimeoutError("session did not idle within 60s")
```

The code uses the Python SDK.